Capacity planning for a Claude API service gets harder when the amount of reasoning is not fixed in advance. Tokens spent on thinking take part of the `max_tokens` amount, use space in the context window and count toward rate limits. Their quantity shifts from request to request whenever Claude is choosing its own thinking allocation dynamically, the mode known as adaptive thinking.